For a temporary raise in a Claude Enterprise member's spend limit, keep the `id` returned when you set the override. Later, passing it to the Spend Limits API's `DELETE /v1/organizations/spend_limits/{spend_limit_id}` removes the override, and any default inherited from the member's seat tier, group, or organization applies again. Only per-user overrides can be removed this way. Both steps need `write:spend_limits` on an Enterprise Admin API key, shown here in the Python SDK:

```python
import anthropic

client = anthropic.Anthropic()

spend_limit = client.beta.organization.spend_limits.set(
    scope={"type": "user", "user_id": "user_01AbCdEfGh"}, amount="75000"
)

client.beta.organization.spend_limits.delete(spend_limit.id)
```